# Glossary of prompt cache terms, each with a measured result

**5-minute and 1-hour durations.** These are the two lifetimes for a prompt cache entry on the Claude API, and the longer one has the higher write price. The cheaper choice turns on how many turns follow a long pause. On Anthropic's 20-issue triage job with Claude Sonnet 5.5, the shorter duration averaged 19% below the longer one with no pauses, 5% above it with 5% of turns paused (inside run-to-run variation), and 54% above it with 10% paused.

**Keep-alive request.** This is an extra request sent during a pause to refresh a 5-minute entry, and Anthropic sent it with `max_tokens: 1`. On Claude Sonnet 5.5, with pauses of 6 to 32 minutes, it undercut the 1-hour setting by 13% to 20% when 5% of turns were paused and by 3% to 10% when 10% were. It cost more when every turn followed a pause of at least 6 minutes.

**Unchanged resend at 1 hour.** This request repeats a prompt cached at 5 minutes, adds nothing, and asks for the longer duration. In October 2026 tests on Claude Fable 5.1, Claude Opus 5.5, Claude Sonnet 5.5 and Claude Haiku 5.5, it read the entries 31 times out of 31 without extending them. Repeated 8 minutes later, it read nothing in all 12 trials.

**Cache-read share.** This is the portion of input tokens served from the cache. For first-party Claude API agent loops in the 14 days ending August 23, 2026, the median was 84.2% and the upper quartile 91.7%.

**Organization-day.** This is the unit behind those shares: 303,003 of them, from 106,487 organizations. Each used caching and sent 10 or more requests with tool definitions and results, averaging at least 9 prior tool calls per prompt.